`target`, `issuer_id`, `oauth_scope`, `workspace_id`, and `name` accompany `match` in this `anthropic_federation_rule` for the Anthropic Terraform provider on the Claude API. A GitHub Actions run that matches exchanges its OIDC token for a short-lived access token acting as the targeted service account in that workspace. The output exposes the ID of the rule the workflow authenticates with.

```hcl
resource "anthropic_federation_rule" "deploy" {
  name      = "research-deploy"
  issuer_id = anthropic_federation_issuer.github.id
  match = {
    claims = {
      repository_id       = var.github_repository_id
      repository_owner_id = var.github_repository_owner_id
      ref                 = "refs/heads/main"
      event_name          = "push"
    }
  }
  oauth_scope = "workspace:developer"
  target = {
    service_account = { service_account_id = anthropic_service_account.ci.id }
  }
  workspace_id = anthropic_workspace.research.id
}

output "federation_rule_id" {
  value = anthropic_federation_rule.deploy.id
}
```